**Questions about using a subpoena-triage memo's objections and citations**

These answers concern the subpoena-triage skill in the litigation-legal plugin of Anthropic's claude-for-legal repository.

*Can the objections table be sent to the issuing party as written?*
No. The table lists relevance, burden, privilege, duplicative and other objections under the columns Objection, Legal basis, Applies to, Strength and SME verified?. Each row needs `[SME VERIFY]`, a reviewer's confirmation of jurisdiction, rule currency and waiver risk, before it is asserted in writing. This includes the attorney-client and work-product privilege row, which is pre-rated "strong (always)".

*Are the cited authorities verified?*
The memo template says they are AI-generated and unverified. Before anyone relies on a rule, case, statute or regulation, especially in objections, a motion to quash or correspondence with the issuing party, it should be checked for accuracy, good-law status and local variants in Westlaw, CourtListener, Trellis, Descrybe or the firm's platform. The template warns: "Fabricated or misquoted citations in filed documents have resulted in sanctions."

*Which citations come first?*
Those with `verify` tags. Source tags such as `[Westlaw]` and `[web search — verify]` show each citation's origin, and the template assigns `verify` tags higher fabrication risk.

*What if the user is a non-lawyer with no attorney review yet?*
The skill tells Claude to produce a one-page brief for an attorney: subpoena type, issuing authority, deadlines, scope, objections and their strength, privilege and burden issues, proposed response posture, what could go wrong and what to ask. It names a professional regulator's referral service as the fastest starting point for finding a lawyer, such as a US state bar, the SRA or Bar Standards Board in England & Wales, or the Law Society in Scotland, Northern Ireland, Ireland, Canada or Australia.